Personal connectors in Claude are connectors that individual members add for their own use. They remain available in organizations that use Enterprise-managed auth, the Team and Enterprise plan feature through which admins provision connector access centrally. Enterprise-managed auth handles the connectors an admin enables for the organization, and members can add personal connectors on top of those to reach additional services.